**Will 100 strict tools fit in a single call?**

On Claude Sonnet 5.6 they fit the count, and on Claude Sonnet 5.5 they don't. One hundred is well under the 256 strict tools that the newer model permits in a request, but it is five times the 20 that the older model permits. A set of 300 would be too many for either one. These per-request counts for strict tool use belong to the Claude API's schema complexity limits, which Claude Sonnet 5.6 raised.